Getting a skill to an entire group in a Claude Enterprise organization is now possible, the Claude changelog reports, but it depends on an admin. Sharing with that specific group has to be allowed by the admin, and the admin also has to switch on the control called group sharing for skills.